The anthropic-sdk-typescript repository's contributor guide, `CLAUDE.md`, states: "Two options that conflict are an error, not a warning." It attaches a compatibility condition. Rejecting an option that the SDK used to ignore is a breaking change, so a contributor deprecates the option first. Both points sit among the error rules that the guide says every client library shares, whatever its language.